**Corrections to an internal wiki page on the Claude API**

An editor went through a team's wiki entry about integrating with the Claude API and marked three lines as wrong. Each appears here as it was written, followed by the fix.

> "Rust developers have no client SDK and must write HTTP calls by hand."

*Correction.* A Rust client SDK for the Claude API exists. Its status is beta, and the wiki should say so wherever it recommends the SDK. The full list should also name the remaining languages: Python, TypeScript, C#, Go, Java, PHP and Ruby.

> "Our usage tier only determines how fast we can send requests."

*Correction.* That describes half of a tier. Usage tiers are how the Claude API organizes an organization's limits, and every tier includes two things: rate limits, which are per-minute maximums on requests and on tokens, and a spend limit, which is the maximum monthly cost of API usage.

> "There is no way to see our rate limits, so guess from traffic."

*Correction.* The Claude Console displays them. Anyone who needs to know how many requests and tokens per minute the organization may use should open the Rate limits page:

```
https://platform.claude.com/spending/rate-limits
```

The editor also suggested linking to that Console page from the wiki in place of pasting the numbers. An organization can move up to a higher tier over time, and copied figures would describe only the tier that applied on the day they were copied.